# Test plan for an integration migrated to `computer_toolset_20260801`

These tests cover an application that executes Claude's desktop actions after moving from the beta tool `computer_20251124` or `computer_20250124` to the computer toolset on the Claude API. A *member* is one of the toolset's tools, such as `key` or `left_click`.

**1. The entry has no legacy fields.** The toolset rejects five fields from the old entry. In Python:

```python
REJECTED = {"name", "display_width_px", "display_height_px",
            "display_number", "enable_zoom"}

def check_entry(entry):
    assert entry["type"] == "computer_toolset_20260801"
    assert not REJECTED & entry.keys()
    assert "defer_loading" not in entry
```

**2. `defer_loading` is consistent.** The last assertion exists because this option belongs in `configs` now. If the integration uses it, also assert that all enabled members carry one identical value, and that no other option unsupported on toolset entries remains.

**3. All blocks get handled, in order.** Feed the loop a response with four `tool_use` blocks and confirm four sequential executions. A loop that reads only the first block fails this test.

**4. A failure halts the batch.** Make the first of the four blocks fail. Nothing further should execute, and the other three should be answered with `Not executed: an earlier computer action in this turn failed.` An integration that can't run batches yet can limit Claude to one action per turn through the tool parameters.

**5. `repeat` is honored.** Call `key` with `repeat` set to 1, 5 and 100, the allowed range being 1 to 100, and count the presses. One press for a `repeat` of 5 means the field is being ignored.

**6. Images are resized locally.** Capture an oversized screen and verify that both screenshot and zoom output fit the model's image limits, because the toolset rejects oversized images and won't downscale them. Then verify that a coordinate from the resized screenshot maps back to the correct screen position.